Picking a model for requests that you bill to a customer's linked organization on the Claude API means choosing from a defined set. The Haiku options are `claude-haiku-4-5-20251001` and `claude-haiku-5-5`. For Sonnet, there are `claude-sonnet-4-6`, `claude-sonnet-5`, `claude-sonnet-5-5` and `claude-sonnet-5-6`. Opus covers `claude-opus-4-5-20251101`, `claude-opus-4-6`, `claude-opus-4-7`, `claude-opus-4-8`, `claude-opus-5`, `claude-opus-5-5` and `claude-opus-5-6`. Mythos offers `claude-mythos-preview`, `claude-mythos-5`, `claude-mythos-5-1` and `claude-mythos-5-2`, and Fable offers `claude-fable-5`, `claude-fable-5-1` and `claude-fable-5-2`. Together these are the supported models of the Linked billing beta.